**Q: What kinds of requests set off the build-mcpb skill?**

A: The build-mcpb skill (version 0.1.0, in the mcp-server-dev plugin of the anthropics/claude-plugins-official repository) is meant to trigger on phrases such as "package an MCP server", "bundle an MCP", "make an MCPB", "ship a local MCP server" and "distribute a local MCP". Discussion of ".mcpb files" counts too, and so does any mention of bundling a Node or Python runtime with an MCP server.

It also applies without those words, when someone needs an MCP server that interacts with the local filesystem, desktop apps or OS and that must be installable without the user having Node or Python set up. MCPB is the format it builds: a local server packaged with its runtime.